A QA lead needs one number that shows whether a redesigned assistant still gets customers what they asked for, whichever internal path it takes. For the support-desk example run in anthropics/single-agent-loop-kit, the main metric agreed on 2026-10-08 was golden task completion, using `evals/golden.jsonl` with `evals/run_eval.py`. At that time it held 12 end-to-end tasks, graded on backend actions and the reply text, not the route. Tags gave per-agent slices, such as returns at t04-t06 and cross-domain at t11-t12.

The baseline was measured on `KIT_MODEL=claude-opus-5` at 12 tasks x 2 reps. It covered tasks complete, latency per task, tokens per task, model calls per task, and how far the score moved between reps.